**Glossary of client-side fallback terms**

Client-side fallback is a beta Claude Platform feature. These terms describe its parts, each with the mistake it is most tied to.

**Middleware.** The SDK component that notices a refusal and retries the request on another model.

**Fallback list.** The models the developer wants tried after a refusal. A list with nothing in it switches the middleware off, and refusals are then left unretried.

**Fallback entry.** One item in the fallback list. A retry carries over the settings of the original request, and the entry is where to override one that the fallback model rejects with a 400 error: set the field named in the error to a different value, or to `null` to remove it. A typical trigger is `speed: "fast"`. In a stream, the Ruby, Java, C# and TypeScript SDKs use only `model` and `speed` from the entry.

**State object.** The record of which model answered. The same object has to travel with each request of a conversation. When it is missing, every turn is sent to the first model again.

**Credit token.** What the middleware needs in order to continue a stream after a refusal. Not every refusal has one, and the cases vary by SDK, so a stream can finish in a refusal with fallback models unused. The application then repeats the request without streaming or handles the refusal in its own code.